Keep the session page open in the Claude Console while a Claude Managed Agents (beta) message streams if you want to examine that message's event deltas. A message that streamed during that time gains an extra view alongside its event JSON. A Developer or Admin finds it in the session viewer's Inspector panel, on the Events tab, under the name Deltas.